**After context editing clears something, where's the summary?**

*I enabled it expecting a short recap of the removed tool results and can't find one.*

There is none to find. Context editing, a beta feature of the Claude API, prunes: the stale tool results or thinking blocks it clears are removed from the transcript and not replaced by anything. Summarizing is what compaction does, and compaction is a separate feature (`compact_20260112`, beta `compact-2026-01-12`).

Choose by what you want left behind. If old tool outputs no longer matter and can simply go, use context editing with beta `context-management-2025-06-27`. If you want a summary, you are looking for compaction.